After restoring a backup, a developer at a birdwatching app finds last spring's export of Access Transparency events and wonders whether those copies still match what was logged. She does not want to disturb the scheduled check that runs every night.

`axt-verify events FILE` fits. This command of Anthropic's verifier for the transparency log (beta) takes events already in hand, such as an auditor's sample, your own export or a re-export. It proves that each event in the file is still committed in the log under the current checkpoint, the signed statement covering the log's entries. It does not read the Activity Feed and does not touch the state file that `axt-verify run` maintains.

A different command serves a narrower need: `axt-verify checkpoint` performs only the checkpoint and append-only steps.